**Q: I've fixed scaling, resolution and prompts, and my Claude computer use agent is still erratic. What now?**

Inspect the failures directly. Anthropic's guide "Best practices for computer and browser use with Claude" (May 13, 2026), written for the Claude 4.6 family and Opus 4.7, gives two steps for a model that still acts unpredictably after the standard click fixes. First, log the full transcripts. Second, overlay the clicks that the model predicted on the source screenshots.

The aim, in the guide's words, is "to understand what the model is actually seeing and deciding." The guide adds that some failures aren't about click accuracy at all, such as a menu that the model cannot see in the browser viewport.